`session.thread_status_idle`, when a Claude Managed Agents (beta) subagent sends it, lists pending calls in `stop_reason.event_ids`, but it is not guaranteed to follow the events for those calls. On the primary stream, the session-level event stream, it can arrive ahead of the `agent.tool_use`, `agent.mcp_tool_use`, or `agent.custom_tool_use` events that it lists. Sending a `user.tool_confirmation` for a call whose event has yet to arrive can return a 400 error.